"One lever per round, frozen arm" is a rule for eval-driven cost-reduction searches on Claude-powered apps. A lever is an axis that can be changed, such as the prompt, the effort setting or the model. Each round moves exactly one of them, measured against a frozen arm, a configuration that is held unchanged. The rule makes wins and regressions attributable to the single axis that moved.